**Test Plan: A Request Builder That Targets Claude Haiku 5.5**

Scope: an internal module that assembles Claude API requests and reads the responses. It was written for Claude Haiku 4.5 and now targets Claude Haiku 5.5. Each test guards one behavior of the newer model.

1. **No rejected fields.** Assert that a built request never contains `budget_tokens`, never ends with assistant prefill (a partly written assistant turn for the model to continue), and never sets a sampling parameter to a non-default value. Each of these returns a 400 on Claude Haiku 5.5. When the API version is `2026-10-21`, assert that sampling parameters are absent altogether, because any value is rejected there.

2. **Valid thinking and effort pairs.** Claude Haiku 5.5 runs adaptive thinking by default and offers no other mode. Generate every `effort` level from `low` to `max`, and assert that the builder emits `{type: "disabled"}` only for `high` and below. With no level set, expect the default, `medium`.

3. **Missing thinking text.** Feed the parser a response without thinking text and assert that it succeeds, since omission is the default. The debug path must request `display: "summarized"`.

4. **History edits.** Modify an earlier turn in a stored conversation and assert that the module flags its stored thinking blocks as invalid. Under preserved thinking, editing earlier turns invalidates replayed thinking blocks.

5. **Computer use.** For the Claude API and Google Cloud targets, assert that the toolset is `computer_toolset_20260801`.

6. **Refusals.** Supply a response with `stop_reason: "refusal"`, which the model's safety classifiers can produce. Assert that the module reports it to the caller. Claude Haiku 5.5 has no server-side fallback, so any recovery belongs to the application.